**Which models can I run in a Claude Managed Agents session? Need exact IDs.**

Claude Managed Agents (beta) sessions support 20 models. Grouped by family, the IDs are:

- **Fable:** `claude-fable-5-2`, `claude-fable-5-1`, `claude-fable-5`
- **Mythos:** `claude-mythos-5-2`, `claude-mythos-5-1`, `claude-mythos-5`, `claude-mythos-preview`
- **Opus:** `claude-opus-5-6`, `claude-opus-5-5`, `claude-opus-5`, `claude-opus-4-8`, `claude-opus-4-7`, `claude-opus-4-6`, `claude-opus-4-5-20251101`
- **Sonnet:** `claude-sonnet-5-6`, `claude-sonnet-5-5`, `claude-sonnet-5`, `claude-sonnet-4-6`
- **Haiku:** `claude-haiku-5-5`, `claude-haiku-4-5-20251001`

Only two of these carry a date suffix: `claude-opus-4-5-20251101` and `claude-haiku-4-5-20251001`. The oldest-numbered Sonnet on the list is `claude-sonnet-4-6`, and the only preview-named entry is `claude-mythos-preview`.